**Q: Where do I submit a Claude plugin, and who's allowed to?**

Submissions go through the developer portal at claude.ai/directory/manage. That portal handles both things you'd list in the Claude directory: the plugin itself, and its MCP server submitted as a connector. Eligibility depends on your plan. Anyone on a paid Claude plan can submit. On Team and Enterprise plans, the submission has to come from an Owner, so a developer who is a regular member of such an organization needs an Owner to submit the plugin and the connector.